**I expected `Anthropic::MessageCreateParams::ServiceTier::AUTO` to be a Sorbet `T::Enum` value. It looks like a plain symbol instead. Why?**

It is a symbol, `:auto`. The Anthropic Ruby SDK doesn't depend on `sorbet-runtime`, so it cannot provide `T::Enum` instances. It provides "tagged symbols" in their place. These are always primitives at runtime, while their Sorbet type also records which enum they belong to:

```ruby
# :auto
puts(Anthropic::MessageCreateParams::ServiceTier::AUTO)

# Revealed type: `T.all(Anthropic::MessageCreateParams::ServiceTier, Symbol)`
T.reveal_type(Anthropic::MessageCreateParams::ServiceTier::AUTO)
```

The revealed type combines the `ServiceTier` tag with `Symbol`, so treat the constant as a symbol in your running code rather than as an enum object.